**Worked example: asking for a deck with the Slideworks plugin**

Suppose a user has added the Slideworks plugin from the Claude marketplace and writes, "Make me a PowerPoint deck summarizing our quarterly results." The steps below trace that request through what the plugin's listing describes.

1. **The request matches the skill.** The plugin includes a skill called `slideworks-deck`, whose description says to use it whenever the user asks for a deck. A quarterly results deck is such a request.
2. **The skill works through the connector.** `slideworks-deck` builds its slides and decks with the plugin's other component, the Slideworks connector, which connects to `mcp.slideworks.io`.
3. **References are browsed slide by slide.** According to the listing, the plugin looks through Slideworks' reference slides and core layouts for each slide in the deck. The skill's description credits the connector with picking curated layouts on the Slideworks master.
4. **The deck is rendered.** Rendering happens on the Slideworks master, and the skill's description assigns this job to the connector as well.
5. **The deck is inserted.** The listing states that the plugin inserts the deck once.

The result, in the listing's terms, is a consulting-grade PowerPoint deck built from Slideworks' curated library. In this example the browsing step covers every slide of the quarterly deck, whereas the insertion occurs a single time.